Three colleagues at a small ticketing company each have something to plan. One needs a sales report from the database, one is sketching how a mobile app will talk to the server, and one wants to reshape incoming records step by step.

All three jobs match example topics in the data-explorer template of the Playground plugin for Claude Code, which creates playgrounds: single-file HTML explorers with controls, a live preview and a copyable prompt.

The report writer fits the SQL query builder, which covers tables, joins, filters, group by, order by and limit. The app developer fits the API endpoint designer, which covers routes, methods and a request/response field builder. The third colleague fits the data transformation pipeline, whose stages are source → filter → map → aggregate → output. Each of them would adjust the controls, check the preview and copy the generated prompt back into Claude.